**EFS transcripts delivered to an end customer on Amazon Bedrock**

Transcripts that an end customer receives under Enterprise Frontier Safeguards (EFS), when it holds its own S3 bucket and KMS key, omit two things: the platform's system prompt and the platform's tool definitions. Here the platform is the company that serves Claude to the end customer through Amazon Bedrock. Because the end customer reviews Safety Cases in this arrangement, the omission affects prompt design. The platform should keep content from the end customer's users out of the system prompt, since the customer's reviewers won't see it there.